The coordinator of a coding bootcamp wants students on Sonnet and Haiku models only in Claude Code. Most students never touch the model picker, so she also needs the out-of-the-box choice to land on one of those two families.

A pair of settings covers both needs:

```json
{
  "availableModels": ["sonnet", "haiku"],
  "enforceAvailableModels": true
}
```

`availableModels` restricts named selections to Sonnet and Haiku models. `enforceAvailableModels` extends that list to the **Default** option in the `/model` picker, which then resolves to the first of the listed models that is available. Without the second key, **Default** could still resolve outside the list under the default prefix matching.

To enforce this for the whole bootcamp, she deploys both keys in managed settings. `enforceAvailableModels` requires Claude Code v2.1.175 or later.